**Q: I've been telling our team that `forceLoginOrgUUID` guarantees every Claude Code session belongs to our organization. Is that accurate?**

That overstates it. For Claude Code managed from the Enterprise Admin Console, the `forceLoginOrgUUID` check runs on the developer's computer and isn't a security boundary. It also doesn't check the organization of a saved Claude Console key or of an Anthropic profile. Unless you require the organization sign-in as well, both of those credentials still work on the Anthropic API, and a saved Claude Console key also works at an `ANTHROPIC_BASE_URL` that the developer sets. The key does limit several bypasses, such as signing in to another organization or with a personal Claude account.